Graduate students using a physics problem-solving workbench ask for quicker replies, and the developer is tempted to make the model work less hard on everything, from exact-answer questions to research-level problems.

Anthropic's figures for a single Claude Opus 5.5 agent show the loss varies by workload. At `low` effort, compared with the default `medium`, it scored 3.4 points lower on Humanity's Last Exam (HLE) for 30% less time on the typical task, and 14.0 points lower on an internal set of research-level physics problems for 47% less time.

A gentler option keeps `medium` and adds a sentence saying that time matters plus an elapsed-seconds clock like `[elapsed 252s]`. It scored 2.5 points above `low` on HLE and 11.0 above on physics. It is slower, though: across HLE, physics and the DRACO research benchmark, the typical task took 1.2 to 3.2 times as long as at `low`.